A data engineer at an insurance-software vendor holds two datasets about the company's Claude Enterprise use: a telemetry stream from Cowork and Claude Code in his own warehouse, and session records fetched from Anthropic. He has begun hand-building a spreadsheet that maps people in one to people in the other.

The spreadsheet is unnecessary. OpenTelemetry (OTEL) events, the per-event telemetry that Cowork and Claude Code stream to infrastructure the company runs, share organization and user identifiers with Compliance API records. The two can be joined on those identifiers.

In practice he loads both into the warehouse and matches rows by organization and user. When telemetry shows a burst of activity from one engineer, the join leads to that person's Compliance API records, including the session transcripts that a Compliance Access Key with `read:compliance_user_data` retrieves.